**`SearchPlugins` and `SuggestPluginInstall` in Claude Code cloud sessions**

`SearchPlugins` and `SuggestPluginInstall` are the two tools to deny with permission rules so that Claude stops suggesting plugins in Claude Code cloud sessions. In a session that reads the repository's `.claude/settings.json`, commit both names under `permissions.deny` in that file:

```json
{
  "permissions": {
    "deny": ["SearchPlugins", "SuggestPluginInstall"]
  }
}
```

One exception applies. When the managed settings for the session set `allowManagedPermissionRulesOnly`, Claude Code ignores permission rules in the repository's `.claude/settings.json`, these deny rules included. The rules must then go in those managed settings.